**Q: I'm drafting the Claude Cowork announcement and wrote "a smarter way to ask Claude questions." Good enough?**

That line sets the wrong expectation. Claude Cowork works with a user's files, tools and browser and hands back finished work, which is a different experience from asking Claude questions. Your messaging should prepare people for that difference.

Build the announcement, and every later launch message, around the delegation model. Users describe a task, provide context and tools, define what good looks like, and come back to finished work. The result is a deliverable, such as a document, a financial model, a research memo or a formatted report, and not just an answer. A wording like "hand Claude a real task and come back to the finished deliverable" fits the product far better.